**Fortinet and the Claude Compliance API**

Fortinet offers a data security posture management integration with Anthropic's Claude Compliance API. It monitors and analyzes user interactions within Claude Enterprise, including prompts and uploaded files, to detect potential exposure of sensitive data such as PII (personally identifiable information), PHI (protected health information), CHD (cardholder data), and authentication data. The integration provides visibility, alerting, and auditability for AI usage, helping security teams strengthen governance, compliance, and data protection across enterprise AI workflows.